A hobbyist named Wen wrote an MCP client that states its protocol version once, on the first call, and skips it afterwards. Later calls fail with `400 Bad Request`.

The Model Context Protocol (MCP) 2026-07-28 is stateless, so every client request must carry two fields in its `_meta` metadata: `io.modelcontextprotocol/protocolVersion`, a string, and `io.modelcontextprotocol/clientCapabilities`, of type `ClientCapabilities`. Servers read them to learn the version and capabilities in use without relying on prior connection state. A request missing a required field is malformed, and the server must reject it with JSON-RPC error `-32602` (Invalid params) and, on HTTP, status `400 Bad Request`.

Wen adds both fields to each call:

```json
{
  "jsonrpc": "2.0",
  "id": 2,
  "method": "tools/call",
  "params": {
    "name": "get_weather",
    "arguments": { "location": "New York" },
    "_meta": {
      "io.modelcontextprotocol/protocolVersion": "2026-07-28",
      "io.modelcontextprotocol/clientCapabilities": {}
    }
  }
}
```